An analyst at a coffee wholesaler likes working in the terminal and wants Claude to tidy up supplier notes from the command line. Her company reaches Claude through Google's Agent Platform, and she is hunting for an option that points the `ant` command-line tool at their Google Cloud project.

She can stop looking: the `ant` CLI doesn't support Claude Models on Google Cloud (Google managed). Two supported routes remain.

The first is cURL, which keeps her in the terminal. She runs `gcloud auth login` or `gcloud init`, gets a token from `gcloud auth print-access-token`, and sends requests to an Agent Platform endpoint URL ending in `:rawPredict`.

The second is the Anthropic SDK. In Python, `pip install -U "anthropic[vertex]"` installs the package that provides the `AnthropicVertex` client.